Risk detection is a feature of self-hosted Claude Managed Agents that runs a daily check and can pause agents. It sends email in two situations: when the daily check finds new high-risk sessions, and when it pauses an agent. Those messages go out through an SMTP server that you connect to your Claude Managed Agents server. Email is set up once, on the server, and that setup comes before you turn risk detection on.